**Five mistaken beliefs about scripting EFS customer-owned storage**

Enterprise Frontier Safeguards (EFS), currently in beta, can keep a workspace's Sealed Safety Data in an Amazon S3 bucket that you own. Developers who automate the setup with the Admin API and an Anthropic SDK may hold the assumptions below.

**"An External Storage is my bucket."** It is Anthropic's record of the bucket. Registering through the Admin API tells Anthropic which bucket you plan to use and creates that record.

**"`pending_configuration` means my request was malformed."** A successful registration comes back with `"status": {"type": "pending_configuration"}` and `"setup_template_version": null`. Next to them are `"type": "external_storage"`, the `id`, the `display_name` and `provider_config` that were submitted, and the `created_at` and `updated_at` timestamps.

**"Any name I control is safe to register."** That depends on what creates the bucket. If the setup file from the Claude Console does it, `bucket_name` must not match a bucket that you already own.

**"Setting the token is enough; the SDK will prefer it."** The preference runs the other way. With `ANTHROPIC_AUTH_TOKEN` and `ANTHROPIC_API_KEY` both present, the API key is what gets sent. These requests call for an access token with the `org:admin` scope, so unset `ANTHROPIC_API_KEY` first.

**"The SDK takes care of every header."** It sends the credential and `anthropic-version` for you, and on External Storage requests it includes `anthropic-beta: efs-2026-10-01`. The gap is workspace requests that set `inference_data_privacy`, such as attaching or detaching a bucket. For those you pass `efs-2026-10-01` to the SDK in your own code.